Eval runs for a long-running lab-protocol planning agent are expensive, yet its developer tests every Claude model and effort pairing for completeness. An eval-driven cost search on the Claude API avoids that by pruning. Once a configuration passes the quality floor it becomes the incumbent, and only cells projected to cost less than it are run.

In a replayed frontier-hard migration, this rule skips the mid tier's high-effort cell without running it. The actual program paid real money to learn that the cell was priced above the incumbent.

Projections need care. Multiply the tier's token prices by a measured token profile matched to the candidate's effort level, and never project from priors alone. In one measured case, using the incumbent's higher-effort profile read 2.8× too high. A pruned cell is deferred, so the developer re-admits it if the projections recalibrate.